Social Posts Skills - Automations.app is a plugin listed in the Claude marketplace on claude.com. It bundles 15 Agent Skills, all aimed at organic social media posts. The listing describes these skills as platform-neutral. Among the skills it names are social-content-calendar, social-carousel-storyboard and social-link-cta-review, and the marketplace page offers an "Add to Claude" button for the plugin.